The host api.pagespool.com is what Pagespool for Zint connects to. Pagespool for Zint is one of two components bundled in a Claude marketplace plugin that makes barcode labels, QR code signs and single UPC, EAN or ISBN codes. The second component is named barcode-generator. Together the two form the plugin called Barcode Generator, found at claude.com/marketplace/plugins/barcode-generator.